**Which fields would a `tests.json` tracker for a multi-session Claude task have?**

One example layout has a `tests` array plus summary counts at the top level:

```json
{
  "tests": [
    { "id": 1, "name": "authentication_flow", "status": "passing" },
    { "id": 2, "name": "user_management", "status": "failing" },
    { "id": 3, "name": "api_endpoints", "status": "not_started" }
  ],
  "total": 200,
  "passing": 150,
  "failing": 25,
  "not_started": 25
}
```

Every object in the array carries an `id`, a `name` and a `status`. The status values used are `passing`, `failing` and `not_started`. Below the array, `total` gives the number of tests, and there is one count per status: 150 passing, 25 failing and 25 not started out of 200. Keeping test state in JSON like this makes the schema requirements explicit to Claude.